**Omitted Claude's response; last user message has the async call's first `running` result. New partial output came in. Append it to that block?**

No. Leave the block as it is and hold the output for now. On the Claude API, output doesn't belong in a first running result, the call's initial `tool_result` saying that work is underway. Adding a second block isn't possible either, since a message can contain only one result for each call.

You have two ways forward. Keep waiting and include the new output in the call's final result. Or, if Claude should see it sooner, send the request again, get Claude's response, and then deliver the output as a late result after that response.